**Why does Claude for Outlook miss emails when it searches?**

*I asked Claude to search my whole mailbox and it skipped a message I know is in Deleted Items. Our company blocks some sensitivity labels, but this email doesn't have one.*

Sensitivity label blocking, an Enterprise plan feature, narrows results in several ways. Lists and searches in Claude for Outlook omit email with a blocked Microsoft Purview label, along with email whose label cannot be read. In addition, while your organization blocks at least one label, a search of the whole mailbox leaves out Deleted Items and Junk Email, which explains your missing message. Under the same condition, Claude may not be able to list subfolders.